To tell Claude about her catering company's quoting rules, a developer wrote a 1,500-character summary wrapped in `<purpose>` tags, covering menus and pricing in detail without saying which requests call for them. The rules are packaged as an Agent Skill, a set of instructions that Claude loads on demand, and the summary sits in the `description` field of the `SKILL.md` frontmatter.

Three changes are needed. The field holds at most 1,024 characters, so she trims it. XML tags are not permitted, so she removes them. It must say both what the Skill does and when Claude should use it, so she adds the trigger. Leaving it blank isn't an option either, since `description` must be non-empty.

```markdown
---
name: catering-quotes
description: Builds itemized catering quotes from guest counts and menus. Use when a customer asks what an event will cost.
---
```